# How to Join, Leave and Ask for Help as a Breakout Room Attendee (Zoom Windows Meeting SDK)

A regular meeting participant works with breakout rooms through the Attendee role, whose interface is `IBOAttendee`. These steps follow the breakout rooms example in the Zoom plugin for Claude, and each assumes a non-null `IBOAttendee* attendee`.

**1. Join the assigned room.** `GetBoName()` returns the name of the room the participant was placed in. `JoinBo()` enters it, needs no room ID, and returns a bool that reports success.

```cpp
const zchar_t* roomName = attendee->GetBoName();
bool success = attendee->JoinBo();
```

**2. Ask the host for help when needed.** `RequestForHelp()` sends the request and returns a bool. The plugin's example skips the call if `IsHostInThisBO()` is true, since the host is already in the room.

```cpp
if (attendee->IsHostInThisBO()) {
    std::cout << "[BO] Host is already in this room" << std::endl;
    return;
}
bool success = attendee->RequestForHelp();
```

**3. Leave the room.** The host can disable returning to the main session, so the example tests `IsCanReturnMainSession()` before it calls `LeaveBo()`.

```cpp
if (!attendee->IsCanReturnMainSession()) {
    std::cerr << "[BO] Cannot return to main session (disabled by host)" << std::endl;
    return;
}
bool success = attendee->LeaveBo();
```

**Watch the spelling.** The attendee methods end in a lowercase "o": `JoinBo()` and `LeaveBo()`. The Assistant role's interface, `IBOAssistant`, has similar methods written `JoinBO(roomId)` and `LeaveBO()`, with a capital O, and its join call takes a room ID.